A scheduled task can still run while every one of a user's devices is offline, provided it runs in a remote session. Anthropic announced this on July 7, 2026 as part of a beta in which sessions run remotely. The product whose scheduled tasks work this way is Claude Cowork, which Anthropic's changelog entry of that date extended from desktop to web and mobile.